**Token storage in the local Microsoft 365 connector**

The local Microsoft 365 connector, a server that Claude Desktop on 3P runs as a process on each user's device, keeps its Microsoft Entra tokens on that same device. Claude Desktop encrypts them with the operating system's secure storage. Every connector entry configured in `managedMcpServers` gets a token store of its own. The tokens survive a restart of the app, so a user is not asked to sign in again each session.